# How to write the plan in the single-agent-loop-kit audit

Step 0 (Audit) of the skill in Anthropic's single-agent-loop-kit repository produces a plan for moving a router and its subagents toward one agent loop. Each agent receives a verdict: `main` (the router), `fold` (becomes a skill, tools, or both), `merge:<other>` (combined with another subagent), `as-tool` (keeps its own context and is called like a tool), or `keep` (the full handoff stays). The skill gives Claude this procedure.

1. **Copy the template.** Copy `templates/PLAN.md` to `single-loop/PLAN.md`.
2. **Leave two sections for later.** "Evals" is completed by step 1. "Changes" is completed as each change is made.
3. **Fill in Verdicts.** Write one line per agent, giving the reason and the evidence.
4. **Fill in Glue.** List the code that goes away as subagents fold.
5. **Fill in Prompt notes** with what was found while reading each prompt.
6. **Build the Worklist as checkboxes.** Merges go at the top, folds follow, and as-tool changes come last. Within a group, put the highest traffic first. When there is no traffic data, put the lowest risk first, meaning the fewest tools that change something and the best eval coverage.
7. **Account for the router in the first fold.** That fold also turns the router into the main agent, which may now answer and call tools itself. Both belong to one change.
8. **Fill in Open questions for owners.**
9. **Fill in "Left as it is, and why"** with the `keep` rows.